**`version` in a `predefined_agents` entry (Anthropic Terraform provider)**

The `version` field of a `predefined_agents` entry determines which version of the named Claude Managed Agents agent runs as a subagent or in a workflow. When it references the resource's own attribute, as below, the entry tracks the researcher agent: an apply that changes the researcher also updates the list. When `version` is a literal value instead, the entry stays pinned to that version.

```hcl
{ agent = { id = anthropic_beta_agent.researcher.id, version = anthropic_beta_agent.researcher.version } }
```